**Stored agent turns use the Messages API shape**

Developers who know the Anthropic Messages API will recognize the format of messages read back from a Claude Agent SDK session: a dict with `role` and `content` keys. That dict sits in the `message` attribute of a wrapper that also records who spoke, as a `type` of `"user"` or `"assistant"`, and carries a `uuid`. The wrapper is called `SessionMessage`, and the Python function `get_session_messages()` (available since `claude-agent-sdk` v0.1.51) returns one for each message.

```python
from claude_agent_sdk import get_session_messages

messages = get_session_messages(session_id, directory="/path/to/project")
first = messages[0]
content = first.message.get("content", [])
```